A data engineer has written four lookup functions for company research and bundled them, and now needs to connect the bundle to her agent. In the Python Claude Agent SDK, custom tools are wired in through two settings of `ClaudeAgentOptions`. The first, `mcp_servers`, maps a server name to a bundle of tools built with `create_sdk_mcp_server()`. The second, `allowed_tools`, lists the tool names. Anthropic's agent-sdk-workshop guided demo sets both at its tools stage:

```python
mcp_servers={"research": research_server},
allowed_tools=[
    "mcp__research__search_company_news",
    "mcp__research__get_company_financials",
    "mcp__research__get_recent_press_releases",
    "mcp__research__get_competitive_landscape",
],
```

Here `research_server` is the bundle and `"research"` is the name she registers it under, which reappears inside each listed tool name. With the two settings filled in, the SDK runs an agentic loop, a repeating cycle of tool calls and results, rather than returning a single response.